**Q: I need to convince my team that on-demand tool loading is worth building into our MCP host. How big can the token difference be?**

An illustrative comparison for Model Context Protocol (MCP) hosts puts two approaches side by side. Loading all tools upfront consumes about 150,000 tokens on definitions alone. Progressive discovery uses about 2,000 tokens, because it loads only what the task requires.

Progressive discovery is the pattern in which the host fetches definitions via `tools/list`, holds them back from the model's context, offers the model a lightweight `search_tools` meta-tool, and injects full definitions only as needed. Treat the two figures as an illustration of the gap and not as a fixed result for every host. If your tool set is small and its definitions take up little of the context window, loading all tools is fine.